Replay, in the Anthropic SDK's helper for message threads (beta, Claude Messages API), means sending the full conversation again in a new create request in place of continuing the old thread. The helper can do this because it holds every message in memory. It replays when a turn fails with `thread_not_found`, `thread_already_continued` or `thread_continue_in_flight`, and it makes one such attempt.